**Network team swaps the forward proxy's CA on Friday. What's my sequence?**

*I own the Claude Enterprise MCP tunnel stack, and our images were built with the current CA.*

Plan two rounds, one on each side of the switch. Each round means building the images, pinning their digests, and applying the change to the running install.

- **Before Friday's change:** Place both the old certificate and the new one in `forward-proxy-ca.crt`. Build, pin the digests, and apply.
- **After the change:** Leave only the new certificate in the file, then build, pin, and apply once more.

That first round is the only time that `forward-proxy-ca.crt` holds two CAs. For the builds, repeat just the five steps that add the forward proxy's CA to the images.